A developer at a meal-delivery startup reuses a multi-Region key from the company's central security account for a workspace on Claude Platform on AWS. Attaching it fails.

Her key breaks the state and location rules for customer-managed encryption keys (CMEK) on Claude Platform on AWS. The key must be enabled, single-Region, and in the same AWS account and region as the workspace. A multi-Region key in another account misses two of these requirements, so she needs a single-Region key in the workspace's own account and region.

Her own permissions matter as well. The principal she is signed in as needs `kms:DescribeKey`, `kms:Encrypt`, and `kms:Decrypt` on the key. Claude Platform on AWS has no **Verify** step, so a gap in any of these shows when she attaches the key.